The maintainer of a screenplay-feedback tool prefers to avoid beta features, but one writer's session is stuck. The Claude API returns a 400 `invalid_request_error` that begins `messages.7.content.0` and says the `thinking` block there "is bound to a different conversation." The maintainer's first idea is to delete only that piece of Claude's earlier reasoning.

Removing blocks is a valid way to continue, but it has to reach further than the one named. The steps are:

1. Strip the block at the position that the error names, here `messages.7.content.0`.
2. Strip every `thinking` and `redacted_thinking` block after it in that same message.
3. Strip every `thinking` and `redacted_thinking` block in all later messages.
4. Retry the request.

The stripped blocks must also stay out of later requests, so the tool should save the cleaned history in place of the old one.